**Using a gcloud token to delete a vault credential**

The output of `gcloud auth application-default print-access-token` can authorize the removal of a credential from a vault. Placed in the `Authorization` header as a bearer token, it accompanies a `DELETE` request like this one:

```bash
curl https://claude.googleapis.com/v1/projects/$ANTHROPIC_GOOGLE_CLOUD_PROJECT/locations/global/workspaces/$ANTHROPIC_GOOGLE_CLOUD_WORKSPACE_ID/invoke/v1/vaults/$VAULT_ID/credentials/$CREDENTIAL_ID \
    -X DELETE \
    -H 'anthropic-version: 2026-10-21' \
    -H 'anthropic-beta: managed-agents-2026-04-01' \
    -H "Authorization: Bearer $(gcloud auth application-default print-access-token)"
```

The call shown is the Google Cloud (Anthropic managed) version of Delete a Credential, a beta endpoint of the Claude API.